**Q: I figured whatever Anthropic learns from Clio stays inside the company. If it ever gets published, could someone spot my usage in it?**

The insights do not necessarily stay internal. Anthropic may share aggregate, privacy-preserving insights about how its AI systems are being used with external audiences or with the public, in order to further its mission. Clio, the Anthropic system for privacy-preserving usage analysis, guards against identification through aggregation thresholds. These thresholds require each insight to represent a meaningful diversity of users and inputs. That requirement is what guards against someone identifying an individual's specific usage patterns from an insight that Anthropic shares.